# Reading a content scan result in the Plugins API

A plugin version stored through Claude Platform's Plugins API can carry a content scan, which the API reports in the version's `content_scan` object. Two results let the version through: `pass` and `warn`. Any other result blocks it, which means the version cannot be served or members lose the plugin.

A scan that has not finished also needs attention at some point. You choose the time limit yourself, and 15 minutes is one example. A version still `processing` at that limit goes through the same troubleshooting as a blocked one. Results can change between reads, and when a later read differs from an earlier one, the later result is the one to act on.

## Completed scans that block

**`completed` with `fail`.** The scan found a problem, and `reason` names the main concern. You have two ways forward: change the files and store a new version, or accept the concern by allowing the failed scan in claude.ai.

**`completed` with `unknown`.** Store a new version. When that version reads `unknown` too and the files contain nothing you would change, contact support.

## Whether the result is enforced

Content scanning can be on or off, and the Plugins API has no field that tells you which. The working assumption is therefore that a result blocks, unless you know that scanning is off.

With scanning off, a scan normally blocks nothing, and you can go on with the version. The result stays stored, however. Should someone turn scanning on later, that stored result counts from then on, so a `fail` recorded while scanning was off can withhold the plugin afterward.